The characters `[` and `]` have two readings in the Windows filesystem entries of Anthropic Sandbox Runtime (srt). In an entry without `*` or `?`, they are characters of the name. In a glob pattern they are read as a character class, as on the other platforms srt supports, and the pattern is also expanded beneath a folder that has them in its name.